**We pull our data from a scheduled export file, not a live API. I assume Claude is supposed to check whether that file is fresh. Is that right?**

Yes. For scheduled exports, the build-connector skill in Anthropic's Small Business plugin tells Claude to look at the file's age. When the file is older than the interval at which it is expected to arrive, Claude is to say so. This rule sits under the skill's "silent failure" gotcha, which covers connectors that stop working without telling anyone and then produce confidently wrong output. An export that has quietly stopped updating is one form of that problem, and reporting an overdue file lets the owner know the numbers may be stale.